**Which fork commit a rerun covers when none is named**

The commit that was latest when the maintainer commented is the one that Claude Approvals can treat as covered if a vouching comment on a fork's pull request names no commit. Vouching is how a maintainer, a person with write access, allows classifiers to run for a fork's commit outside observe mode. The comment in this case is the bare command, with no full SHA after it:

```
@claude approvals rerun
```

Adding the full SHA states exactly which commit the maintainer read.